What is left to tune after a Messages API request has removed Claude's reasoning? The response now opens directly with the answer or the first tool call and carries no reasoning blocks, yet its text and its tool calls are still produced under a setting that the developer controls. That setting is effort, which stays in force when thinking is off.